Someone can delete a Google service account and later create another with an identical address. A Workload Identity Federation rule on Claude Platform, which controls whose Google identity tokens may be traded for Claude API access tokens, needs a value that the replacement cannot share. The numeric unique ID serves that purpose, since Google does not assign it twice. It appears in the token as the `sub` claim. Match it together with the `email` claim, which carries the human-readable address.